# Agents and sessions in the beta Bedrock API

The beta Bedrock API reference in the Claude Platform docs places all of its endpoints under one path prefix, `/anthropic/v1/`. The endpoints cover seven kinds of object: agents, sessions, session events, session threads, memory stores, memories and memory versions. This passage deals with the first two.

## Agents

The collection path for agents is `/anthropic/v1/agents`. A `POST` to it creates an agent, and a `GET` lists agents. Adding an identifier narrows the request to one agent: `GET /anthropic/v1/agents/{agent_id}` fetches it, and a `POST` to that same path updates it. Two further operations hang off the agent's path as suffixes, one to archive the agent and one to list its versions.

```
POST /anthropic/v1/agents/{agent_id}/archive
GET  /anthropic/v1/agents/{agent_id}/versions
```

## Sessions

Sessions follow a similar layout. `POST /anthropic/v1/sessions` creates a session and `GET /anthropic/v1/sessions` lists sessions. The path of a single session, `/anthropic/v1/sessions/{session_id}`, accepts three methods: `GET` fetches the session, `POST` updates it and `DELETE` deletes it. Archiving is a separate operation with its own suffix.

```
POST /anthropic/v1/sessions/{session_id}/archive
```

## How the two differ

Agents and sessions can both be created, listed, fetched, updated and archived, and both use `POST` for updates. The reference lists a delete endpoint for sessions and none for agents. It lists a versions endpoint for agents and none for sessions.